**Q: Who's supposed to adopt MCP Server Cards first, servers or clients?**

Servers can go first. SEP-2127 (created 2026-01-21) lays out a three-phase migration path for MCP Server Cards, the metadata documents that describe a remote Model Context Protocol server before a client connects:

1. **Phase 1 (optional):** Servers begin exposing cards, without requiring any client support.
2. **Phase 2 (recommended):** Clients implement card fetching for enhanced discovery and pre-connection validation.
3. **Phase 3 (future):** The ecosystem develops tooling around cards for registries, security scanning and automated discovery.

A server operator therefore doesn't have to wait for clients, because clients that don't support cards can ignore them and keep connecting through configured endpoints.